Choosing the `auto` permission policy for a Claude Managed Agents agent does not rule out pauses. When `auto` arrives at no determination, the call waits for the client, as calls do under `always_ask`. A PHP event loop using the beta SDK detects the pause by inspecting tool events, namely `agent.tool_use` and its MCP counterpart `agent.mcp_tool_use`, and testing the `evaluatedPermission` property:

```php
$isToolCall = in_array($event->type, ['agent.tool_use', 'agent.mcp_tool_use'], true);
$needsDecision = $isToolCall && $event->evaluatedPermission === 'ask';
```